A sales trainer preparing reps to meet bankers and investors wants to know what those buyers ask about AI and whether that has changed. Divya Mehta, founding product manager at the finance AI platform Hebbia, described a shift in July 2026. Two or three years earlier, she said, customer questions were defensive, about hallucinations and whether the math was right. "Today, those conversations have changed completely. They're: how can I automate more of my workflow? How do I sequence more steps together? How can I generate ten, fifteen, twenty slide decks in one click with high fidelity and consistency?" She also said: "Compressing the deal lifecycle has a massive impact on a firm's ability to compete for those investments." Mehta spends roughly half her time with Hebbia's largest customers.